A game studio keeps separate Claude Console organizations for its two labels. Before a maintenance script touches anything, its developer wants it to print which organization its credential belongs to.

The Claude Admin API, which manages an organization's members, workspaces, invites, and API keys programmatically, answers this in one call. A Console Admin API key starts with `sk-ant-admin...`, and only organization members with the admin role can provision one. The Python SDK needs no special client for it: the default client reads the Admin API key from the `ANTHROPIC_API_KEY` environment variable. With the key stored there, `client.organization.retrieve()` returns the organization, including its `id` and `name`.

```python
import anthropic

client = anthropic.Anthropic()

organization = client.organization.retrieve()

print(f"id: {organization.id}")
print(f"name: {organization.name}")
```